**The LLM judge layer in agent grading**

The LLM judge layer is an addition to programmatic checks when grading a Claude agent that acts on an environment. It takes the form of a rubric judge or a pairwise judge, which compares two outputs. Its scope should be limited to taste dimensions that a check cannot see, such as readability, minimality of the diff, or the quality of the PR description. It should not decide success from a coding transcript, because a judge reading that transcript grades the narration and not the result.